Covering every way a Claude API request can fail in Go takes an outer split and an inner split. The outer one separates error responses from network trouble; the inner one sorts responses by status. `errors.As` with `*anthropic.Error` performs the first, and `switch apierr.StatusCode` performs the second.

```go
_, err := client.Messages.New(ctx, params)
if err != nil {
    var apierr *anthropic.Error
    if errors.As(err, &apierr) {
        switch apierr.StatusCode {
        case 404: // model or resource
        case 429: // back off, unless it is a spend cap
        default:  // remaining statuses
        }
    } else {
        // e.g. *url.Error
    }
}
```